**An exclusion closed without srt's deny**

An excluded path can keep the sandbox account out even when Anthropic Sandbox Runtime (srt) fails to write its deny there. That happens when the path's existing access list gives the account no read, and a directory also passes none down to objects created or already inheriting beneath it. The check has a limit: srt does not walk an excluded store, so an object inside could still hold its own allow. The Windows (alpha) profile read grant reports this state as `selfClosed`.